To send spans from an Anthropic organization's workspaces to an OpenTelemetry collector, an organization defines a destination. The destination says where the collector's OTLP/HTTP endpoint is, which request headers accompany every delivery, what goes into the exported spans, and which workspaces are covered. Destinations are owned by the organization, and when several enabled destinations cover the same workspace, each of them receives that workspace's spans. In the Anthropic Terraform provider, such a destination is declared with the `anthropic_beta_telemetry_destination` resource.